**When a Managed Agents session has no credits or hits a spend limit**

An organization or workspace that is out of credits, or that has reached its spend limit, is unable to make model requests. In a Managed Agents session on the Claude API (beta), this condition shows up in the event list from `GET /v1/sessions/{session_id}/events` as a `session.error` event with the error type `billing_error`. A retry loop is the wrong response, since repeated attempts under unchanged credentials keep failing until the caller fixes the billing state. The error object also includes `message` and `retry_status`.